**Working clients, missing routing benefits**

A Model Context Protocol (MCP) server may rely on intermediaries routing tool calls by values mirrored into `Mcp-Param-{Name}` headers, such as a region name. When an older client connects over Streamable HTTP, it keeps working, but the header-based routing advantage that the server may count on is absent. SEP-2243, created 2026-02-04 and now Final, describes this backward-compatibility outcome for clients that lack support for the `x-mcp-header` extension, the schema annotation that selects which tool parameters become headers.